**Who can publish a Claude plugin, and where**

Publishing a plugin to the Claude directory takes a paid Claude plan, and anyone on such a plan can do it, except that Team and Enterprise organizations submit through an Owner. The same rule covers the plugin's MCP server, which is submitted as a connector. Both submissions are made from the developer portal, found at claude.ai/directory/manage.